Tomás changed one line in a logistics script, swapping the model name to `claude-sonnet-5-5`, and every request now fails with a 400 error. The script still sends `thinking={"type": "enabled", "budget_tokens": 1024}`, and the message reads: `"thinking.type.enabled" is not supported for this model. Use "thinking.type.adaptive" and "output_config.effort" to control thinking behavior.`

That manual-budget form of extended thinking is legacy, and Claude Sonnet 5.5 does not accept it on the Claude API. The fix is adaptive thinking, in which the model decides how much to reason on each request, combined with an effort level that steers how hard it thinks. The corrected Python SDK call:

```python
import anthropic

client = anthropic.Anthropic()
response = client.messages.create(
    model="claude-sonnet-5-5",
    max_tokens=16000,
    thinking={"type": "adaptive"},
    output_config={"effort": "high"},
    messages=[{"role": "user", "content": "Order these six deliveries: ..."}],
)
```

Valid effort values are `"low"`, `"medium"`, `"high"`, `"xhigh"` and `"max"`, with `"high"` as the default.